A freelance developer with a MacBook has a desktop-controlling agent working in a minimal Docker example. Her next goal is an agent that fails less often and costs less to run, and she wants to see how such agents are commonly built.

The README of the Anthropic Computer Use Demo (anthropics/claude-quickstarts), which is a deliberately minimal containerized reference, sends readers looking for production-readiness patterns to a different project: the Computer Use Best Practices quickstart. That quickstart runs natively on macOS with no container and pairs with Anthropic's computer-use best-practices guide. It shows common patterns for making computer-use agents more reliable and cost-effective: explicit tool definitions, image sizing and pruning, prompt caching, server-side compaction, batched tool calls, a sandboxed shell and trajectory recording. The guide is at https://claude.com/blog/best-practices-for-computer-and-browser-use-with-claude.